**My teammate created an MCP tunnel yesterday, but it's missing from the server picker when I set up my agent in Claude Managed Agents. Where did it go?**

Check which workspace you're in. Tunnels are created in a workspace, and the MCP server picker for Claude Managed Agents shows tunnels from the current workspace only. The **MCP tunnels** list in the Claude Console is filtered the same way. Switch to the workspace your teammate used, with the workspace picker in the sidebar of a page that belongs to a workspace.

Whether you can edit the tunnel is a separate matter. Managing tunnels in the Console requires the admin organization role. Organization developers can view tunnels there but can't change them.